Kofi rewrote the description of his company's published connector in the Claude connector directory and sent it off. An hour later a colleague points out that it mentions a feature that hasn't shipped, and he wants to pull the text back.

The editing flow in the dashboard at claude.ai/directory/manage allows for this. An author works on the listing's submission detail page, saves edits along the way, and then submits them for review. Submitted changes are marked as pending until a reviewer approves them. At any point before approval, the author can discard the pending changes.

Kofi opens the detail page, sees that his edit is still pending, and discards it. He then writes a corrected description, saves it, and submits again. Discarding is available only before approval, so he acts while the change is still waiting.